Structured outputs and strict tool use share one grammar pipeline on Claude Platform. The first makes Claude's response follow a JSON schema sent with the request; the second is switched on for a tool by setting `strict: true`. The common pipeline is matched by common zero data retention (ZDR) terms: eligibility is qualified, prompts and outputs are not stored, only the JSON schema is cached for up to 24 hours since last use, and restrictions apply to Covered Models.